**Usage credits on seat-based Claude Enterprise plans**

Usage credits allow team members to continue working after they reach their seat's usage limits on a seat-based Claude Enterprise plan. Owners are the ones who can enable them. Seat-based plans are the legacy Enterprise plans with Standard and Premium seats, where a flat monthly fee per seat includes usage limits, and they are no longer available for new Enterprise contracts.